**Changing a lead agent without disturbing its subagents**

A developer who edits a lead agent's system prompt may want its subagents to stay on the versions they were already on. That is what happens in Claude Managed Agents (beta), provided the update request omits the list of saved subagents: existing pins carry over untouched. The reverse also follows. Such an update never brings in a subagent's newer version. Getting that version means updating the lead agent so that it is referenced in `subagents.predefined_agents`, inside the `multiagent` block of type `multiagent_20261001`. That type is unavailable on Amazon Bedrock.